`availableModels` is a Claude Code setting that administrators place in managed or policy settings. It acts as an allowlist, restricting which models users can select. The value is a list of entries, and this example allows the Sonnet and Haiku families:

```json
{
  "availableModels": ["sonnet", "haiku"]
}
```

Here each entry names a whole model family and doesn't pin a single version.